**Custom settings** is the option under **Deploy** that opens the deployment settings pane for a Claude model in the new Microsoft Foundry portal. To reach it, select **Discover**, then **Models**, and pick a model from the catalog, where each model is listed a single time no matter how many hosting options it supports. The neighboring option, **Default settings**, automatically configures the deployment as Hosted on Azure when the model is available in both hosting options (Hosted on Azure and Hosted on Anthropic).